A trade journalist writing about automation in insurance needs an executive's estimate of how many decisions happen today with no person involved, and how far that might go. Bill Pieroni of DXC Technology, which builds on Claude, supplied both numbers in Anthropic's customer story about the company. "Right now in the insurance industry, about 1% of decisions are autonomous," he said. He defined autonomous strictly: "I'm talking no one touches, no one thinks about it." He then gave his target: "My vision is that it goes to 50%." That would be a fifty-fold jump in a business that makes millions of judgment calls per carrier. The journalist should attribute both figures to Pieroni, presenting 1% as his estimate of the present and 50% as a vision, not an achieved result.